# Briefing: what the browser toolset reports about tabs, downloads, text and logs

**Scope.** This briefing covers four kinds of information defined for the `browser` toolset in the Claude platform's beta Messages API.

**Open tabs.** A `browser_state` block has a `tabs` inventory, and each open tab in it is a `BetaBrowserStateTabEntry`. The caller assigns the tab's identifier, which appears as `tab_id`. The page currently showing is described by `title` and `url`, either of which may be an empty string; for a blank tab, both are legitimately empty. One entry, and only one, is marked `active` whenever `tabs` is non-empty, and it is the tab that is active after the call.

**State changes.** The type `BetaBrowserStateChange` takes one of four forms. Three are named for downloads: `BetaBrowserStateChangeDownloadStarted`, `BetaBrowserStateChangeDownloadCompleted` and `BetaBrowserStateChangeDownloadFailed`. The remaining one is `BetaBrowserStateChangeTabOpened`.

**Page text.** Calling `get_page_text` yields plain text made from the page's visible text content, with article content prioritized. The action is suited to text-heavy pages such as articles and documentation.

**Console output.** Calling `read_console` yields one line for each console entry, covering log entries, errors and warnings. The output is what has accumulated since the driver attached to the tab and since the last read. This window comes with a warning: if the tab predates attach, an empty result does not mean no traffic.